A command-line migration helper written in C# exits whenever the agent stops working, including moments when it has only paused for the user's go-ahead. The developer tried a timer to guess when the job was finished, which proved no better.

Claude Managed Agents (beta) signals the end through status events. Stop reading on `BetaManagedAgentsSessionStatusTerminatedEvent`. Also stop on `BetaManagedAgentsSessionStatusIdleEvent`, but only when its stop reason is not `BetaManagedAgentsSessionRequiresAction`. An idle event that requires action does not end the loop.

```csharp
bool done = false;
await foreach (var e in stream.Enumerate())
{
    switch (e.Value)
    {
        case BetaManagedAgentsSessionStatusIdleEvent idle:
            Console.WriteLine($"Idle: {idle.StopReason.Type.Raw()} {idle.StopDetails}");
            done = idle.StopReason.Value is not BetaManagedAgentsSessionRequiresAction;
            break;
        case BetaManagedAgentsSessionStatusTerminatedEvent:
            done = true;
            break;
    }
    if (done) break;
}
```

`stream` is the session's event stream, opened through `WithRawResponse.StreamStreaming(session.ID)`. Print `StopDetails` as shown, because it can show a refusal.